Confirming cache hits once at launch does not protect a Claude API application from later edits to the code that builds its prompts. Each such edit calls for a fresh verification, and an ongoing check is preferable to a manual glance. Two forms work: monitoring on the response's `usage` fields, or an integration test that sends the same request twice and asserts that the second response's `cache_read_input_tokens`, the tokens served from the prompt cache, exceeds zero.